# Reference card: `wag` credential field names across SDK languages

A team that manages Claude Managed Agents vaults from more than one language meets the same credential fields under several spellings. This card covers the `wag` credential used for workload authorization grants (WAG), a by-request beta on the Claude API in which an agent calls an MCP server as itself.

The `auth` object of the credential has `type` set to `wag`, plus `mcp_server_url` and the optional `scope` and `aud_tenant`.

| API field | Java | PHP | C# | Go |
|---|---|---|---|---|
| `mcp_server_url` | `mcpServerUrl` | `mcpServerURL` | `McpServerUrl` | `MCPServerURL` |
| `aud_tenant` | `audTenant` | `audTenant` | `AudTenant` | `AudTenant` |
| `scope` | `scope` | `scope` | `Scope` | `Scope` |

The server URL needs the most care when porting code, since all four languages capitalize it differently. Java and PHP differ only in `Url` versus `URL`. C# writes `Mcp` and `Url`, where Go writes `MCP` and `URL`.

What each field holds:

- **Server URL:** the MCP server's `https` URL as declared on the agent.
- **Scope:** the OAuth scopes to request, separated by spaces.
- **Tenant:** the identifier of your account on the authorization server, for example `acme-prod`. Set it if the server requires one, which is typical when you have several accounts on one server.

The MCP server's documentation tells you which of the two optional fields to fill in. All of these fields are immutable in every language. If a Go service created a credential with the wrong `AudTenant`, the fix is to replace the credential with a new one.